Out of all the eval cases for a Claude-powered beekeeping advisor, exactly one answer ran far too long. The developer, annoyed by it, rebuilt the system prompt around brevity. On the next run the overall score fell.

This is overgeneralizing: seeing a pattern in a single failure and rewriting the whole prompt around it. In eval hill-climbing (`/claude-api hillclimb`), where an app is improved through repeated runs of a fixed eval, it is the most common way to make the score go down. The remedy is proportion. Before editing, the developer checks how many of the train cases, the ones open for analysis, show the same behavior, and scales the change to that count. A behavior found across many traces can justify a substantial edit. One vivid failure does not justify restructuring the prompt.